Dana covers onboarding for a regional clinic network, and she keeps forgetting one detail when she asks Claude for a new hire's plan. Last week she omitted the city, and this week she left off the first day of work.

The fix is to have the saved instructions prompt her. A skill in Claude is a saved set of instructions for one task, and the example `/first-week-plan` skill from Claude Academy's HR tutorial starts by asking for four inputs:

1. The new hire's name
2. The role
3. The location
4. The start date

Location matters because the skill uses the leave addendum for that location. Dana gets this behavior by including "It should ask for the new hire's name, role, location, and start date" in the message that asks Claude to turn her request into a skill.